**The health check passes, then the first call crashes**

A ski resort's snow-report writer has a home-made readiness test: if the Anthropic SDK client can be created, the service is marked healthy. It passes. The first real Claude API request then throws a file-not-found error.

The service uses Workload Identity Federation, and `ANTHROPIC_IDENTITY_TOKEN_FILE` holds the path to the JWT issued by its identity provider. The SDK opens that file lazily, at the moment of the token exchange, so a path that does not exist goes unnoticed until the first request. Creating the client proves nothing about the file.

To fix the error, confirm that the projected-token volume is mounted and that the variable's path matches the token's real location. The readiness test can check this itself:

```bash
test -f "$ANTHROPIC_IDENTITY_TOKEN_FILE"
```